A configuration file that stores one Claude Haiku 4.5 model ID per platform needs three separate values to cover the Claude API and the two Amazon Bedrock listings. Direct Claude API calls take `claude-haiku-4-5-20251001`. The general Amazon Bedrock listing takes `anthropic.claude-haiku-4-5`. Calls made with InvokeModel or Converse go to the `bedrock-runtime` endpoint, and they take the longest of the three, a Bedrock-style ID that begins with `global.` and ends with `-v1:0`:

```
global.anthropic.claude-haiku-4-5-20251001-v1:0
```